**Teable plugin for Claude: what's in it?**

Three things are included. One is a connection named Teable, which connects to mcp.teable.ai. The other two are `teable-app-builder` and `teable-assistant-ops`, and both work through the `teable` command-line tool (CLI). With `teable-app-builder` you build, change, run and publish a Teable app from your own machine. With `teable-assistant-ops` you operate Teable projects, including tables, fields, views, records, SQL queries, automations, headless routines and apps, and it needs an environment that can run shell commands. Teable makes the plugin, which is listed in the Claude marketplace.